A freelance C++ contractor needs her Zoom meeting bot to keep handling events until it is told to quit, without spinning the processor while nothing is happening. The partner-built Zoom plugin's skill for the Zoom Meeting SDK for Windows gives a message loop pattern for this. An outer `while (!g_exit)` loop keeps the program alive. Inside it, `PeekMessage` with `PM_REMOVE` processes all pending Windows messages: on `WM_QUIT` the code sets `g_exit = true` and breaks, and any other message goes through `TranslateMessage` and `DispatchMessage`. After each pass the thread sleeps 100 milliseconds to avoid busy-waiting.

```cpp
MSG msg;
while (!g_exit) {
    while (PeekMessage(&msg, NULL, 0, 0, PM_REMOVE)) {
        if (msg.message == WM_QUIT) {
            g_exit = true;
            break;
        }
        TranslateMessage(&msg);
        DispatchMessage(&msg);
    }
    std::this_thread::sleep_for(std::chrono::milliseconds(100));
}
```

The example includes `<windows.h>`, `<thread>` and `<chrono>`.